# Comparison: OAuth and Video SDK credentials for Zoom RTMS

The partner-built Zoom plugin for Claude, in the GitHub repository anthropics/knowledge-work-plugins, helps plan, build and debug Zoom integrations. Its RTMS reference describes two families of credentials for Zoom RTMS and advises choosing one credential mode per deployment: OAuth credentials or Video SDK credentials.

| | OAuth | Video SDK |
| --- | --- | --- |
| Keys | `ZOOM_CLIENT_ID`, `ZOOM_CLIENT_SECRET` | `ZOOM_VIDEO_SDK_KEY`, `ZOOM_VIDEO_SDK_SECRET` |
| Required in | OAuth mode | Video SDK RTMS mode |
| Purpose | RTMS subscription and authentication in Meetings/Webinars mode | RTMS with Video SDK sessions (key); session authentication and signing (secret) |
| Location in Zoom Marketplace | OAuth app credentials | Video SDK app credentials |

The two columns differ first in what RTMS works with. The OAuth pair serves Meetings/Webinars mode, and the reference gives both variables the same job. The Video SDK pair serves Video SDK sessions, and the reference describes the two variables separately: the key is for using RTMS with those sessions, while the secret handles their authentication and signing.

One further variable belongs to a particular kind of OAuth. In Server-to-Server (S2S) OAuth mode, the reference requires `ZOOM_ACCOUNT_ID`, which is used for account-level RTMS token grants. Its value is found in Zoom Marketplace under the Server-to-Server OAuth app credentials.

Following the reference's advice, a single deployment is configured from one column of the table, not both.